Was the water bottle steel or plastic? In one Claude Cookbook sample run the answer depended on which worker LLM's text was read: two versions said 18/8 stainless steel, and the lifestyle version claimed 100% recycled ocean-bound plastic. Nothing reconciled the mismatch, because the code simply collects each worker's output into a list and hands them all back. Adding a synthesis phase, in which an LLM combines the outputs, is suggested only as a next step in the Python orchestrator-workers tutorial of December 19, 2024.